Developers who use yarn instead of npm can still install the TypeScript language server globally, together with the `typescript` package, by running one command:

```bash
yarn global add typescript-language-server typescript
```

This yarn option follows the npm instructions in the README of typescript-lsp, the plugin in Anthropic's `claude-plugins-official` GitHub repository that brings TypeScript and JavaScript code intelligence to Claude Code.